**`tunnel.id` and `tunnel.domain` in a Docker Compose setup log**

`tunnel.id` and `tunnel.domain` are Helm chart names, and the setup log of a Claude Enterprise MCP tunnel uses them even on Docker Compose. Translate them as follows:

| Name in the log | Docker Compose location |
| --- | --- |
| `tunnel.id` | `TUNNEL_ID` in `.env` |
| `tunnel.domain` | `TUNNEL_DOMAIN` in `.env` |
| A key of the `mcp-tunnel` Secret | A file in `data/` |

Use the right-hand column to find the value that an error refers to.